Price is no guide to how recent a Claude model's knowledge is. June 2026 applies to both ends of the current price range: Claude Fable 5.2, the most expensive of the four, and Claude Haiku 5.5, the least expensive. October 2026 applies to the two in between, Claude Opus 5.6 and Claude Sonnet 5.6. These dates are reliable knowledge cutoffs, each marking how far a model's knowledge is at its most extensive and dependable.